Subagent threads in Claude Managed Agents (beta) are the session threads where delegated tasks get done, one thread per subagent. You can list them and stream them. The delegating agent can keep sending follow-up messages to such a thread until you archive it. A session holds at most 25 child threads at a time, and an idle thread that hasn't been archived still counts. Advisor threads and the threads of a workflow run, the background execution of an agent-written program, are left out of that total.